When an agentic eval logs only one total per episode, nobody can tell whether high latency or cost came from the model or from a slow tool or expensive retrieval step. The fix for multi-turn and tool-using tasks is finer recording, with tokens, cost and timing captured for every model call and every tool call. Anthropic's eval-audit-and-sweep skill lists this among the metrics hygiene checks in its `audit.md` file, which Claude applies to an eval before sweeping it across models and inference parameters.